Pub-quiz questions are all that one small product generates, and its developer intends to charge each pub's Claude organization from her own server's credential. One setup field mentions customer tokens, so she plans to leave it empty.

She can't. Her product uses Linked billing, the beta Claude Platform feature through which customers pay for their own Claude usage, and every new Linked billing OAuth app needs this value, even one that never uses customers' tokens. The Claude Console labels it **Default workspace for platform auth mode OAuth tokens**, and the app's setting is named `connection_token_workspace_id`. It identifies the single workspace where requests made with a customer's own access token run. That workspace belongs to her organization, not to the pub's. With no workspace set, the code exchange that finishes linking fails with `unauthorized_client`.